**Q: My Claude Code mod loads a saved count at `session.start`, and it works until I run `/clear`. Then it shows 0, and one click later my saved number is gone. Why?**

`/clear`, `/resume` and `/branch` put each `$.state` value (session-long reactive state) back to its default and fire the `classic.SessionStart` event. Your mod copies from `$.store`, its persistent key-value store, only at `session.start`, so after the reset the pane draws the default. If a callback then saves the `$.state` value, it writes over what you had stored. Copy the value again in a `classic.SessionStart` hook, where `loadCount` is your function that moves the stored count into `$.state`:

```javascript
on('classic.SessionStart', { source: ['clear', 'resume', 'fork'] }, async ($, e, next) => {
  await loadCount($)
  return next(e)
})
```